**Does the plugin version response say anything about scan results? I'd like to see them when I pull a version.**

Look at the `content_scan` object. In the example response for the Get Plugin Version endpoint of the Claude Plugins API (`GET /v1/organizations/plugins/{plugin_id}/versions/{version}`), it has three fields, `status`, `assessment` and `reason`:

```json
{
  "content_scan": {
    "assessment": "warn",
    "reason": "credential_exposure",
    "status": "completed"
  }
}
```

In this example the `status` is "completed", the `assessment` is "warn" and the `reason` is "credential_exposure". These are sample values from one response. The object arrives as part of the `BetaPluginVersion` that the endpoint returns to Claude Enterprise organizations, the only ones with access to the Plugins API.